**Q: Our whole org uses one shared Claude Code cloud environment and needs an API key in it. Can I just paste the key into the environment variables?**

Don't do that, because members' sessions read a shared environment's variables. Add the key as a network secret instead. A network secret is stored outside the session's VM, and Anthropic's agent proxy adds it to requests for the hosts you list.

On a Team or Enterprise plan, an Owner opens the shared environment for editing on the **Cloud environments** page in admin settings, selects the **Network secrets** row and adds it there. Members with the Admin or User role have to ask an Owner. The environment must be Anthropic-hosted, and organizations using customer-managed encryption keys can't save network secrets. Use a narrowly scoped key.